A rate of $10 per million input tokens and $50 per million output tokens was what Anthropic set, as of May 28, 2026, for running Claude Opus 4.8 in fast mode, the option that gives 2.5x the model's normal speed. By Anthropic's account, this came to a third of what fast mode cost on earlier models. The changelog entry's headline put it this way: "Fast mode for Claude Opus 4.8 is three times less expensive." At that point it was offered only as a research preview on the Claude API.